**Q: Say the science teacher plan in `k12-lesson-differentiation` runs long. What gets trimmed first, and is anything off limits?**

The science teacher plan in Anthropic's `k12-lesson-differentiation` skill has a budget of about 2,000 words rendered, or 5 pages. To meet it, Claude is told to tighten the phase and tier sections before touching the closers, which are Why this works and Next Steps.

"Why this works (1)" and "Why this works (2)" are required and cannot be dropped to fit the budget, so phase or tier prose is cut first. The skill's science reference also names the most common overrun: a Worksheet tasks line, the entry listing what each tier's worksheet prints, that restates worksheet content instead of naming it.